**`ui.offer` for mods in Claude Code 2.1.348**

`ui.offer` is something Claude Code fires for mods, and version 2.1.348 widened when it does so. It now also fires before a prompt suggestion is generated, which lets a mod decline that suggestion. A mod that wants to hear only toasts can match on their place:

```
place: "toast"
```